**Questions and Answers: Opus, Haiku and Tool Use in May 2024**

Tool use lets Claude interact with external tools and APIs. Anthropic's May 30, 2024 announcement of its general availability made specific points about individual Claude 3 models.

*What changed for Opus?*
Anthropic said that the Claude 3 family's Opus model would now include thinking tags in its outputs. These tags consist of the word "thinking" in angle brackets, and they were meant to clarify Claude's reasoning and make debugging simpler for developers.

*Why was that added?*
During the tool use beta, many developers had built sophisticated user-facing assistants with Opus, and Anthropic presented the tags as a way to enhance that experience further.

*Who was using Claude 3 Haiku with tools?*
Two featured customers named it. One was Intuned, a browser automation platform that used Claude to power data extraction in its cloud platform. The other was Hebbia, which was building an AI knowledge worker for leading financial and legal services firms.

*What did Intuned report?*
Co-Founder Faisal Ilaiwi said that Intuned ran its benchmarks on Claude 3 Haiku with tool use and found the combination of quality, speed, and price unmatched.

*How did Hebbia apply the model?*
Claude 3 Haiku helped power several complex, multi-step customer workflows. Product Manager Divya Mehta named three uses: generating live suggestions, automating prompt writing, and extracting key metadata from long documents.

*Could these models call tools in parallel?*
No. At general availability on May 30, 2024, Anthropic stated that the Claude 3 models were unable to support parallel tool calls.